**/draft-response has tones called Accountable, Candid, Urgent and Executive. What do those labels mean in practice?**

Each label in the `/draft-response` skill, from Anthropic's customer-support plugin, is tied to a situation and four characteristics. Accountable applies to delayed delivery and means honest, apologetic, action-oriented and specific. Candid is for bad news, where the writing should be direct, empathetic, solution-oriented and respectful. Urgent covers an issue or outage and is described as immediate, transparent, actionable and reassuring. Executive is the tone for escalations: composed, ownership-taking, plan-presenting and confident. Of these four, only the Accountable tone lists "apologetic" among its traits.